Users in different roles get different work-product headers at the top of a deposition outline. The outline's markdown template therefore opens with a placeholder that points to the plugin config's `## Outputs` section, and the title line `# Deposition Outline: [Witness Name]` comes after it. Claude works from this template when it reaches Step 4 of the `/deposition-prep` skill, which belongs to the litigation-legal plugin in the anthropics/claude-for-legal repository on GitHub.